Picture a customer who linked their Claude organization to your product back when your app used the deprecated `org:billing_attribution` scope, and who now needs their own tokens. Keep the user profile that you already have for them and leave their link in place. Repeat the approval from their first link, with `billing:attribution offline_access` as the requested scopes, once the app has those scopes and a default workspace. In Linked billing, which is in beta on Claude Platform OAuth, the term for this is "approve again".